**Browser failures and back-end failures are reported differently**

Where a Claude Platform OAuth failure shows up depends on which leg of the flow failed. If the person's browser is being sent back to your app, read the query string of the redirect URI: it holds `error`, `error_description`, `state`, and `iss`. If your back end posted to the pushed authorization request (PAR), token, or revocation endpoint on `auth.claude.com`, parse the response body, which is normally JSON containing `error` and `error_description`. Most refused revocations also have status 400. The service is in beta, so these details can change.